Budgeting for moderation on a meme-voting site, an engineer has priced the text going into Claude but has no figure for the text coming back. She needs a starting assumption for how many captions get flagged and how long each write-up runs.

Anthropic's content moderation estimate supplies both. Out of 1 billion monthly posts, it assumes that 3% are flagged and that each flagged message produces 50 output tokens. The total is 1.5B output tokens, or 1,500 MTok (MTok means million tokens). Priced per model, the monthly output cost is:

- Claude Haiku 5.5: 1,500 MTok × $0.50/MTok = $750 USD
- Claude Opus 5 or Claude Opus 4.8: 1,500 MTok × $25.00/MTok = $37,500 USD

She substitutes the site's own caption volume into post count × 3% × 50 tokens, and notes in the budget that actual costs might differ from these estimates.